A feature of the Model Context Protocol (MCP) specification can be gone from `draft` while its description survives in the last Final revision that contained it. The upcoming Current revision will not include such a feature, so depending on it is prohibited for implementations built against that revision. The MCP feature lifecycle policy gives this state the name Removed.